**Making sure a test runs against the prompt it claims to test**

Kenji compares two sets of instructions for an agent that labels bug reports. Halfway through his run, a teammate edits the prompt, and Kenji can no longer tell which instructions produced which results.

The `agent` argument of `client.beta.sessions.create` in Claude Managed Agents decides this. In the Python SDK it takes two forms. A plain string uses whatever the agent's latest version is:

```python
session = client.beta.sessions.create(agent=AGENT_ID, environment_id=ENV_ID)
```

A dictionary pins the session to an exact version:

```python
session = client.beta.sessions.create(
    agent={"type": "agent", "id": AGENT_ID, "version": version},
    environment_id=ENV_ID,
)
```

`ENV_ID` is the ID of the Environment, the container template that the agent runs in. Each update to an agent creates a new immutable version, so a pinned session is unaffected by a teammate's edit. For a controlled comparison between prompts, Kenji should use the pinned form.